Data-handling decisions about files uploaded to Claude should not rest on expiry alone. The Claude Files API lets an upload carry an expiry between 1 hour and 90 days, yet that setting is not a control that guarantees the file's deletion. Anyone planning to rely on it is directed to the File expiration part of the Files API documentation beforehand. In PHP, the setting this caution applies to is the `expiresInSeconds` argument of `$client->files->upload()` in the Anthropic SDK.